Shift+Tab is the keyboard shortcut that cycles through permission modes in Claude Code, Anthropic's AI coding agent. A permission mode sets how much Claude may do without asking you first. The three modes people use most are default, acceptEdits and plan, though Claude Code has more modes than these three. Because one keystroke changes the mode, you never have to commit to a single level of oversight forever.